**`BetaManagedAgentsTextBlock.new` in Ruby SDK v2**

`Anthropic::Beta::Sessions::BetaManagedAgentsTextBlock.new` builds a text block instance for Claude Managed Agents (beta). On Ruby SDK v2, which uses API version `2026-10-21`, its `type:` keyword has a default, so the text alone is enough:

```ruby
Anthropic::Beta::Sessions::BetaManagedAgentsTextBlock.new(text: "Hello Claude!")
```

The enum constant `Anthropic::Beta::Sessions::BetaManagedAgentsTextBlock::Type::TEXT` is removed. Nearly all such removals are the `type` of a Managed Agents class under `Anthropic::Beta`. Requests written as hashes still need `type`.